Grace, a QA lead, likes to open chats with a greeting. On the Claude Code screen that lists her unattended tasks she types `hi`, presses `Enter`, and sees only a `Too short` hint. No conversation begins.

That screen is agent view, a research preview feature opened with `claude agents`, and the box at the bottom is its dispatch input. A prompt accepted there starts a background session, so the input expects a task description and not a conversational opener. Any prompt shorter than four characters is rejected with the `Too short` hint so that a stray keystroke doesn't start a session.

Grace should describe what she wants the session to do:

```text
investigate the flaky checkout test
```

Pressing `Enter` on that prompt dispatches a session, and she can watch its row update as Claude works and reply when it needs her.